# Choosing a source order: a decision guide for Enterprise Search

Anthropic's Enterprise Search plugin includes a `source-management` skill that tells Claude how to prioritize connected sources (tools such as chat, email, wikis and CRM) according to the kind of question asked. The skill recognizes decision, status, document, people and factual/policy queries, and it keeps a default for unclear cases. This guide covers four of those orderings. In all of them, a low rank reduces a source's weight in the results and does not remove it from the search.

**Is the user looking for a person?** Questions such as "Who works on..." or "Who knows about..." start with chat, which shows message authors and channel members. The task tracker comes second for its assignees, then cloud storage for document authors and collaborators, then CRM for account owners and contacts, and finally email for its participants.

**Is the user looking for a file?** For "Where's the doc for...", cloud storage is weighted highest as primary document storage. The wiki or knowledge base follows, then email, chat and the task tracker.

**Is the user asking about a rule or fact?** For "What's our policy on...", the wiki or knowledge base ranks first because it holds official documentation. Cloud storage, email and chat follow in that order.

**Is the type unclear?** The default order applies:

1. Chat, described as highest volume and most real-time
2. Email, for formal communications
3. Cloud storage, for documents and files
4. Wiki or knowledge base, for structured knowledge
5. Task tracker, for work items
6. CRM, for customer data